Printing the old variable's version after an update shows the wrong value. In Claude Managed Agents, an update that changes an agent (the stored model, system prompt and tools) creates a new version, but the Java object fetched beforehand still holds the version that was sent in the params. The new one lives on the return value of the beta call `client.beta().agents().update(...)`, read with `updatedAgent.version()`.

```java
var updatedAgent = client.beta().agents().update(agent.id(), AgentUpdateParams.builder()
    .version(agent.version())
    .system("You write concise release notes.")
    .build());
System.out.println("Supplied: " + agent.version());
System.out.println("New: " + updatedAgent.version());
```